Sessions in an infrastructure-as-code helper last for hours. Its developer announces a high-thoroughness mode once and has no plan for reminding Claude or for calling the mode off. Anthropic's orchestration mode example (Claude API, Python, model `claude-opus-5-6`) covers this with three mid-conversation system messages, which are `system` role entries in `messages`, available on supporting models and platforms. `MODE_ENTER` carries the full text on entry, `MODE_REFRESH` is a one-line reminder sent every `TURNS_BETWEEN_REFRESHERS` user turns while the mode is on, and `MODE_EXIT` is the notice that it is off.

```python
if self._exit_pending:
    self._exit_pending = False
    self._mode_announced = False
    due.append({"role": "system", "content": MODE_EXIT})
if self.mode_on:
    if not self._mode_announced:
        self._mode_announced = True
        self._turns_since_reminder = 0
        due.append({"role": "system", "content": MODE_ENTER})
    elif self._turns_since_reminder >= TURNS_BETWEEN_REFRESHERS:
        self._turns_since_reminder = 0
        due.append({"role": "system", "content": MODE_REFRESH})
```

The counter returns to zero after either the entry text or a refresher.